Whenever Dev searches for questions his dog-training clients ask, another trainer's answer sits in a highlighted box above the ordinary links, and that trainer's photos fill the picture row. Dev wants to know who holds those spots.

Anthropic's marketing plugin, in the anthropics/knowledge-work-plugins repository, has a `/seo-audit` skill that measures this as SERP feature ownership, where SERP stands for search engine results page. In the skill, the term means which competitor appears in featured snippets, People Also Ask, image packs or knowledge panels.

It is one of the points Claude compares for each competitor, beside items such as keyword overlap and keyword gaps. Dev can run `/seo-audit` with his URL and ask for a competitor SEO comparison. If he names no competitors, the skill has Claude use web search to identify 2-3 likely ones based on his domain and keyword space.